Conflicts checking and retention policy both stay with the humans when a practice uses the claude-for-legal regulatory-legal plugin to manage matters. Whatever a user declares at intake is what gets recorded, and checking for conflicts remains the practitioner's or firm's responsibility. A closed matter is archived, not deleted, with no retention rule enforced on it, since retention policy falls outside scope. Both exclusions are stated by the plugin's matter-workspace skill among the things it does not do.